The value of AGENT_RUNTIME_ID in Makefile.local is the `agentRuntimeId` that appears when the AgentCore runtime is created. In the archived Long-Horizon Coding Agent Demo (anthropics/riv2025-long-horizon-coding-agent-demo), that creation happens once, on first deployment, through `make create-runtime`. With the ID copied into the local configuration file, the runtime's environment is then updated by running:

```bash
make update-runtime-env
```